**How much of the setup can live in Git?**

The team behind a museum audio guide already keeps its Claude agent's definition in version control. Everything else was created by hand, and the lead wonders which other pieces could sit beside it.

`ant apply`, from Anthropic's `ant` CLI (2.18.0 or later), is the recommended flow for six kinds of Claude Managed Agents resources: agents, environments, skills, memory stores, vaults and deployments. It syncs them from the repo to the Claude API. Each resource is one file, except a skill, which is one directory with `SKILL.md` at its root.

```
agents/guide.md
environments/cloud.yaml
skills/exhibit-notes/SKILL.md
memory_stores/notes.yaml
vaults/team.yaml
deployments/nightly.md
```

Sessions are not among the six. The application creates those per task through the SDK.